**I'm nervous about moving our MCP tunnel from Helm chart 1.x to 2.x. If I forget to set the new tunnel ID key, do I lose the tunnel?**

You don't. When `tunnel.id` is unset, the setup component (the chart's provisioning Job) reuses the tunnel ID already stored in the `mcp-tunnel` Secret on re-run. Setting it explicitly is still worthwhile because your `values.yaml` stays accurate.

Chart 2.0.0 moved the ID from `api.wif.tunnelId` to `tunnel.id`. For the upgrade from 1.x:

- Before upgrading, move the `tnl_...` value to `tunnel.id` in `values.yaml` and delete `api.wif.tunnelId`.
- In the Claude Console, change your federation rule's scope from `org:manage_tunnels` to `workspace:manage_tunnels`.

MCP tunnels on Claude Platform remain in research preview.